The Perplexity Computer plugin, which hands Claude dashboards off to Perplexity Computer for rebuilding in a new thread, provides four tools. Its Claude marketplace listing names them as follows:

```
create_asset_download
import-claude-dashboard-from-url
list_thread_assets
read_thread
```

Three of the names use underscores, while `import-claude-dashboard-from-url` is written with hyphens.